**When skipped cells turn out to matter**

A search that leaves some Claude model and effort pairings untested can throw away the wrong ones if its premise fails for the workload at hand. The premise is that quality climbs with model tier when effort is held fixed. Two safeguards address the risk. One is writing the premise into the plan, so that everyone knows what the pruning rests on. The other is a confirmation registered as part of the search, the registered confirm, which exists partly to expose mis-pruning in a model × effort staircase walk.